**Q: Coded samples. What do I need to say about the key in a protocol built on the clinical-trial-protocol skill's template?**

A: Three things are suggested in Section 10.1.3, Confidentiality and Privacy, of FDA-Clinical-Protocol-Template.md, which Anthropic keeps in its anthropics/healthcare GitHub repository. They apply if research data or samples will be coded. Describe how access to the "key" for the code will be limited. Include a description of the security measures, for which the template mentions a password-protected database, a locked drawer, or other measures. Finally, list the people who have access to the key, either by name or by position. The template presents these as information to consider including.